Opposing counsel in an employment dispute had one strong point, and the paralegal assembling the company's reply wondered whether the safest course was simply not to mention it. Perhaps the judge would overlook it if the brief stayed silent.

Claude, working under the brief-section-drafter skill from the litigation-legal plugin in Anthropic's claude-for-legal repository, is told to do the opposite. When drafting an argument section, it is to take on the other side's best counterargument directly and not hide from it. The skill gives its reason plainly: "a brief that ignores the obvious counter is a brief the judge doesn't trust." So when the paralegal asks for the argument section, the draft should state the opponent's strongest point and answer it. The result remains a draft that a partner reviews before anything is filed.